**How to prepare Claude for grant work at a nonprofit**

Two resources in Claude Academy's "Claude for nonprofits" collection involve showing Claude where an organization's records are. A staff member who wants help with funder research and grant reporting can combine them as follows.

1. **See how another organization oriented Claude.** In "Teach Claude where your nonprofit keeps everything," an operations lead who is new to Claude asks it to learn where her organization stores everything. The idea is to tell Claude where things live once.
2. **Create two reference pieces.** The workflow "Find funders and report on grants with Claude for Nonprofits" opens with a map of where your records are kept and a voice guide.
3. **Follow the example nonprofit.** With the map and voice guide in place, the workflow follows an organization as it finds funders and drafts a grant report.
4. **Ask for research or a first draft.** At each step, the request to Claude is for research or a first draft based on your organization's documents.
5. **Review before use.** Every step ends with you checking what Claude produced before you use it.

For broader skills behind this kind of task, the same collection offers "AI Fluency for nonprofits." It covers research, writing, data analysis and organization-wide AI adoption, all while staying true to the organization's mission and values.